Late on a release night, Dmitri asks Claude Code to open his Mac app and check the export dialog. He gets this message:

```text
Computer use is in use by another Claude session
```

Computer use is the Claude Code CLI feature that lets Claude see the screen and operate apps on macOS 14 or later. It comes with Pro, Max and Ultra plans and is in public beta for Team and Enterprise. The message means a different Claude Code session holds the lock that limits control of the machine to one session. That session keeps the lock until it exits, so Dmitri's fix is to find it and exit it.

If the other session crashed, there is nothing left to exit. Claude releases the lock automatically once it detects that the process is no longer running.